Collecting an agent's words into a transcript string means iterating, because a Claude Managed Agents session delivers its output as blocks and not as one text field. In PHP, each block exposes a `type`, and the code reads `text` only when that type is `text`. The blocks live in the `content` property of the event named `agent.message`, which arrives on the stream opened through the SDK's beta sessions API.

```php
$transcript = '';
foreach ($stream as $event) {
    if ($event->type === 'agent.message') {
        foreach ($event->content as $block) {
            if ($block->type === 'text') {
                $transcript .= $block->text;
            }
        }
    }
    // status checks that break the loop go here
}
```